"UDL defaults applied — sentence supports and vocabulary support across all tiers." is the line printed near the top of a differentiated social studies plan when the teacher named no specific learner needs. When needs were given, a description of them takes its place. Above that line sit the verbatim standard, the grade, the state, the duration and the discipline (history, civics, geography or economics). Together these fields make up the header of the social studies teacher plan defined by the `k12-lesson-differentiation` skill in Anthropic's k12-teacher-skills repository.